The recommendation in the memo template of subpoena-triage, a skill in Anthropic's claude-for-legal litigation-legal plugin, is set at two paragraphs. Within them the memo says what to do about the subpoena, states the objection posture and the production posture, addresses whether outside counsel or the in-house team handles the objections, and considers whether to move to quash.